An identity administrator at a logistics firm, Tomás, notices that the company's login service tracks a pile of long-lived renewal credentials that no application ever redeems. Many were issued to small Model Context Protocol (MCP) clients that were never built to renew anything.

Those credentials are refresh tokens, and MCP SEP-2207 (OIDC-Flavored Refresh Token Guidance, created 2026-02-04, Final) argues against issuing them to clients that don't support the `refresh_token` grant. It names two costs. The Authorization Server wastes resources tracking tokens that will never be used, and the tokens may pose security risks if they leak.

The signal Tomás can check is the client's `grant_types` metadata, since OAuth 2.1 requires clients to register their supported grant types. That metadata is self-reported, so a claim of support is not proof. SEP-2207 preserves the design as accepted; authoritative requirements are in the current MCP specification.